An MCP (Model Context Protocol) server that needs text generated by an LLM can ask the connected client to do the sampling on its behalf. In the 2026-07-28 schema, the message carrying that ask goes from server to client, and its type is `CreateMessageRequest`. A valid one sets `method` to `"sampling/createMessage"` and always includes `params`, which cannot be left out and follows the `CreateMessageRequestParams` interface. The type carries a deprecation notice under SEP-2577, effective with protocol version 2026-07-28.